The Beat/(Miss) column in the Step 3 summary template of the earnings-analysis skill, from Anthropic's financial-services repository, uses a different unit depending on the row. Revenue, EBITDA and operating profit show the beat or miss in dollars and percent. Gross margin shows it in basis points (bps). Adjusted and GAAP earnings per share (EPS) show it in dollars per share.

```
                    Reported    Our Est    Consensus    Beat/(Miss)
Revenue             $X,XXX      $X,XXX     $X,XXX       $XX (X%)
Gross Margin        XX.X%       XX.X%      XX.X%        XXbps
EBITDA              $XXX        $XXX       $XXX         $XX (X%)
Operating Profit    $XXX        $XXX       $XXX         $XX (X%)
EPS (Adjusted)      $X.XX       $X.XX      $X.XX        $X.XX
EPS (GAAP)          $X.XX       $X.XX      $X.XX        $X.XX
```